**Q: My grader definitely runs, but the Eval table in the claude-api skill's full report viewer shows dashes in the metric columns. I assumed it would display whatever I put in `grade`. What's wrong?**

The viewer expects one particular shape. Your eval runner's `grade` output must be a `{metric_id: number}` dict: each key is the id of a metric, and each value is a numeric score. When `grade` takes another form, the declared metric columns in the Eval table show dashes instead of numbers.

Change the runner so that `grade` is emitted as that dict, then rebuild `report.html` with `build-report.mjs`. To confirm the fix, click into one passing case and one failing case in the Eval table. Every declared metric column should show a number in both.